**Q: Half of our team's material lives outside Atlassian, in Google Drive and Slack. I've heard the Teamwork Graph CLI plugin can bring that into Claude Code as well. Is that true?**

Yes. Atlassian Teamwork Graph CLI, a plugin in the Claude marketplace, connects Claude Code to third-party sources as well as to Atlassian's own products. Its listing gives Google Drive, Slack, GitHub and Salesforce as examples, so both tools you mention are named. Note the wording the listing uses: it speaks of "your connected third-party data sources," so the claim is about sources that you have connected. These sit alongside Jira issues, Confluence pages and Bitbucket PRs as part of what Atlassian calls your entire work context.